A developer at a small advisory firm is writing his first package of instructions for Claude and wants to see how a working example identifies itself at the top of its file. He opens the analyzing-financial-statements skill in Anthropic's claude-cookbooks repository.

Its SKILL.md starts with frontmatter, a short block of fields between two lines of three dashes. The block holds just two fields, `name` and `description`:

```
---
name: analyzing-financial-statements
description: This skill calculates key financial ratios and metrics from financial statement data for investment analysis
---
```

The `name` value is the same as the folder the file sits in, `skills/custom_skills/analyzing-financial-statements`. The `description` is one sentence saying what the skill does. Below the frontmatter come the heading "Financial Ratio Calculator Skill" and the instructions themselves.